**Q: Server side: what message do I emit to report progress in MCP, and which fields go in it?**

Send a notification whose method is `notifications/progress`. In Model Context Protocol (MCP) version 2026-07-28, its `params` object holds up to four values:

- `progressToken`: the original token the client supplied with its request
- `progress`: the current progress value so far
- `total`: an optional total
- `message`: an optional text value

The first two identify which request is being reported on and how far it has come. You can drop `total` when you don't know it, and you can leave out `message`; if you include a message, it should be relevant, human-readable progress information. Each new notification's `progress` value must be higher than the previous one.